"It's only reading pages," reasoned the developer of an auto-parts catalog, who grouped page opening with file reading and let both run unchecked. The agent opens manufacturers' pages to confirm which parts fit which cars.

Opening a page is different from reading a sandbox file. In Claude Managed Agents (beta), the `web_fetch` tool requests a URL, and any URL the agent fetches can carry data to the site it points to. For that reason the recommended permission policy for `web_fetch` is `auto`, under which the server evaluates each call and allows it, denies it or pauses it for approval. The agent toolset's default is `always_allow`, so the change must be explicit. The Python `configs` entry is:

```python
{
    "name": "web_fetch",
    "enabled": True,
    "permission_policy": {"type": "auto"},
}
```

The catalog should also set `allowed_domains` on `web_fetch` to the manufacturers' sites it needs.